**What models do and what people decide in security work**

Anthropic's guidance "Preparing your security program for AI-accelerated offense" draws a clear division of labor for an active incident. Models should take notes, capture artifacts, pursue parallel investigation tracks, and draft the postmortem and root-cause analysis. Humans should make three kinds of call: containment, disclosure and customer communications. The principle behind the split is that human decision speed should never be rate-limited by work better handed to an AI, such as evidence collection or write-ups.

The role on the model's side has a name in the post: incident scribe and parallel investigator. While the incident runs, the model can keep contemporaneous notes, timestamp artifacts as they are collected, and follow independent tracks that the responder has not reached. After the incident closes, it can draft the postmortem from the transcript. Anthropic describes this as "the least glamorous application of frontier models to security work" and adds that it is "probably the highest-impact one."

Detection work goes further toward the model. In what the post calls the "detection flywheel," frontier models ingest threat intelligence, generate candidate detections, hunt for matches and tune what fires. Anthropic says they can run that process end-to-end.

Reporting vulnerabilities to other projects is where the post warns about unchecked automation. The quality of a report determines whether anyone acts on it. Open-source maintainers already receive large volumes of low-quality automated reports, and many have begun to ignore anything that looks AI-generated. Adding volume without signal worsens the problem for everyone, the reporter included, so Anthropic says a report should go out only once a human has verified it and will put their name on it.